**Q: Where do I set the org-wide fallback environment for Claude Tag? I can't find it in the Claude Tag settings.**

It lives on the Claude Code admin page. An Owner chooses the organization's default environment under **Cloud sessions** at `claude.ai/admin-settings/claude-code`. An environment is the shared cloud configuration a session's sandbox runs with: setup script, environment variables, and network access level.

For Claude Tag channel sessions in Slack, this default is the last resort. Claude reaches it only after finding nothing in the channel's **Environment** setting, a matching workspace channel rule, the workspace's setting, a matching rule for all workspaces, or the **Slack** page's setting.